**We run Claude Enterprise with Publishing on "Requires review". My skill was approved last month, so I figured updates would go straight through. Also, my role can manage Libraries, so can I just approve it myself?**

Neither works. "Requires review" applies to each submission to the organization library and also to every later version, so your update waits in the same way the original did. The people who can approve are Owners and anyone whose role has Libraries set to "Can manage", but nobody may approve their own submission. You'll need another person with those rights. During review, that approver also picks the audience, deciding whether the skill or plugin goes to everyone or to specific groups.